**How to raise the budget of a paused Claude Managed Agents session**

A session budget caps what one Managed Agents session can spend at list price, and reaching it idles the session with the stop reason `budget_reached`. These steps use the Python SDK, `anthropic>=0.121.0`, with the `managed-agents-2026-04-01` beta header. They apply to a session that was created with a budget, because a budget can only be attached at creation. Here `client` is `anthropic.Anthropic()` and `session` is the paused session.

**1. Send a higher cap.** `sessions.update` takes `budget` in the shape that `sessions.create` uses. The amount is a string of cents, so `"500"` means $5.00. It must exceed what the session has already consumed.

```python
BETAS = ["managed-agents-2026-04-01"]

client.beta.sessions.update(
    session.id,
    budget={"type": "limit", "max_list_cost": {"currency": "USD", "amount": "500"}},
    betas=BETAS,
)
```

**2. Send nothing else.** The raise alone restarts the work. The session returns to `running` without a new user message and carries on with the turn that was cut off, with its context as it was.

**3. Reopen the event stream.**

```python
with client.beta.sessions.events.stream(session.id, betas=BETAS) as stream:
    for ev in stream:
        if ev.type == "session.status_running":
            print("[resumed]")
        elif ev.type == "agent.tool_use":
            print(f"[{ev.name}]")
        elif ev.type == "session.status_idle":
            print(f"[idle] stop_reason={ev.stop_reason.type}")
            break
```

The `session.status_running` event marks the resume, and each `agent.tool_use` event is a further tool call. At `session.status_idle`, a stop reason of `end_turn` means the agent finished, while `budget_reached` means the cap fired first. In the Claude Cookbook's run, the session reached `end_turn` having spent $1.83 of its $5.00 cap.